A tutoring startup's developer, Tomás, keeps a growing table that maps phrases like "divided by" to math symbols, because students type questions in words and his arithmetic function accepts only symbols.

Tool use on the Claude API can take over that translation. Tomás describes his function as a tool with an input schema, and Claude writes input that fits the schema. The Claude Cookbook calculator tool recipe (April 3, 2024, Python SDK, code set to `claude-opus-4-1`) defines one required string parameter, `expression`:

```python
tools = [
    {
        "name": "calculator",
        "description": "A simple calculator that performs basic arithmetic operations.",
        "input_schema": {
            "type": "object",
            "properties": {
                "expression": {
                    "type": "string",
                    "description": "The mathematical expression to evaluate (e.g., '2 + 3 * 4').",
                }
            },
            "required": ["expression"],
        },
    }
]
```

In the recipe's recorded run, the question "What is 15910385 divided by 193053?" became the tool input `{'expression': '15910385 / 193053'}`. Claude replaced the words "divided by" with the `/` operator, so the function received an expression that it could evaluate.